A platform engineering lead notices that her team solves the same build outages twice, because nobody writes down what was learned. She wants a running record that someone actually keeps up, without adding a chore to anyone's shift.

Anthropic's On-Call Kit, the GitHub repository anthropics/oncall-kit, addresses this with `templates/lessons.md`, the template for what it calls "the living incident log". Three parties share the upkeep. Phase 1 of oncall-setup, the kit's guided setup, seeds the log from the team's own incident history, so it does not start empty. After every incident, Claude appends to it without asking, as rule 8 of the kit's CLAUDE.md directs. Humans prune it whenever they like. The lead's remaining job is deleting what no longer helps. The kit is a reference implementation that is not maintained and does not accept contributions.